**Our company already has a zero data retention arrangement. Can I just start calling Claude Opus 5.6 through Claude Models on Google Cloud (Anthropic managed) and treat it as covered?**

Check first. If you hold a zero data retention (ZDR) arrangement, confirm that it applies to Claude Opus 5.6 before you call that model on Claude Models on Google Cloud (Anthropic managed). The check belongs ahead of the first request, including a quick test.

This is easy to miss when copying starter code. The basic Python example for the offering's beta SDK client, `AnthropicGoogleCloud`, passes `model="claude-opus-5-6"`, which is the model ID for Claude Opus 5.6. Running that example unchanged is already a call to the model in question.